`bedrock.WithLoadDefaultConfig(ctx)` and `bedrock.WithConfig(cfg)` are the Anthropic Go SDK's two functions for Amazon Bedrock's `bedrock-runtime` endpoint, where Claude is reached through the `InvokeModel` API. The first takes a context, and the second takes a config value. Either one works for that endpoint. They are not the route to `bedrock-mantle`, which has `bedrock.NewMantleClient`.

```go
import "github.com/anthropics/anthropic-sdk-go/v2/bedrock"
```